**Which plugin marketplaces auto-update out of the box in Code sessions on Claude Desktop 3P?**

In Claude Desktop on third-party (3P), auto-update starts on for most of Anthropic's marketplaces and for Anthropic's list of plugins. From version 20.24353.0, it also starts on for marketplaces that an administrator adds in Claude Code's managed settings, except those whose `ref` is a full commit SHA. Every other marketplace starts with auto-update off.

An off default isn't permanent. Three parties can enable auto-update for a marketplace: the user, Claude Code's managed settings, and the settings of a repository that the user trusts.